**Web sign-in for tenant administrators and Primary Owners in Claude for Government**

The **Choose sign-in** page was removed from Claude for Government web sign-in in release 2026.09.22.1. The change applied to tenant administrators and Primary Owners. The same release placed **Email me a sign-in link** under the form where the person enters a work email, and it made the **Continue** button go straight to single sign-on when the tenant has single sign-on set up.